Someone who uses Claude.ai and wants tidier, more efficient conversations with Claude has a feature meant for that need. Streamlining a user's workflow is the job it is designed to do, and improved organization and efficiency in conversations are the intended results. In Claude.ai, the feature that serves this purpose is called Projects.